Anthropic's email inbox for stock concerns accepts reports about someone claiming to sell Anthropic stock or marketing access to Anthropic equity. The inbox is monitored only for emails related to stock inquiries. Its address is given in the Help Center article "Unauthorized Anthropic stock sales and investment scams," which asks people with these concerns to send an email there.